A `role: "system"` message carrying `clear_at: "next_user_message"` has two stages in a Claude API conversation. It first renders for one turn. After that it remains in the transcript in a cleared state, where it costs no input tokens yet is still part of the prompt prefix. The field needs the beta `mid-conversation-system-clear-at-2026-08-21` and is offered on the models and platforms that accept system messages inside `messages`.

```json
{"role": "system", "content": "Summarize progress briefly.", "clear_at": "next_user_message"}
```